# Vocabulary lesson: first, late, running and final results

Four adjectives describe the tool results used with async tools, a stable feature of the Claude Messages API on supported models such as `claude-sonnet-5-5`. They form two pairs, because each `tool_result` block answers two separate questions.

**When was it sent?** The *first result* sits in the `user` message directly after the tool call. Every result that arrives afterward for that same call is a *late result*.

**Does it end the call?** A block with `status: "running"` is a *running result*, and the call remains open. A block without that status is a *final result*, and the call is over. No other kind of `tool_result` keeps a call open.

Crossing the two pairs gives four combinations:

| | Running result | Final result |
| --- | --- | --- |
| **First result** | The call becomes an async call | The call ends with its one result, as an ordinary call does |
| **Late result** | A progress update; the call stays open | The outcome; the async call ends |

The top-left cell defines the feature. A call is async when its first result carries `status: "running"`, and it is described as running until its final result is in `messages`.

The bottom-left cell is how an application reports progress. Suppose a video-rendering tool is halfway done. The application sends another result for the same call, again with `status: "running"`, and the call goes on.

One slip follows directly from these definitions: a halfway report sent without `status: "running"` is a final result, whatever its text says, so it ends the call.